**Q: I've written proposals for years and always thought the writing was the hard part. Does Anthropic's grant-rfp-writer skill agree?**

It takes the opposite view. The go/no-go reference in the grant-rfp-writer skill, part of Anthropic's Small Business plugin, says "The filter is the skill; the writing is the easy part." By filter it means the go/no-go decision, the choice of whether to bid at all, made before drafting starts.

Its reasoning is that writing a response the organization is disqualified from is the most common and most expensive failure in bid work. The rejection arrives without the response ever being scored. The reference therefore calls a fast, well-reasoned no "the product" and says it is what makes 50 bids a week possible.